**Reviewing a pull request that adds `UpdateAccountTelemetryDestination` to a shared CI role. How much power is that?**

It reaches the whole organization's telemetry. On Claude Platform on AWS, a telemetry destination can export telemetry from every workspace in the organization, in every region. `UpdateAccountTelemetryDestination` authorizes `POST /v1/organizations/telemetry_destinations/{id}`, which changes an existing destination, and `CreateAccountTelemetryDestination` authorizes `POST /v1/organizations/telemetry_destinations`, which makes a new one. Both are account-scoped and are granted with `Resource: "*"`. Putting a workspace ARN in the statement has no effect, so it can't serve as a way to shrink the grant. Approve the change only if you trust that role with all of the organization's telemetry, and apply the same test to the create action.